**Q: I assumed I'd have to present my use case live on a call for the MCP Enterprise IG to consider it. Is that how submissions work?**

No, submitting doesn't happen on the call. The Model Context Protocol (MCP) Enterprise Interest Group (IG) takes problem statements and use cases asynchronously, through either GitHub Discussions or Discord threads. The group's Discord channel is #enterprise-ig. Review is the step that happens in a meeting: contributed problem statements and use cases are looked at during the group's monthly sessions. So write up your use case in a GitHub Discussion or a Discord thread, and the review follows at a monthly meeting.